# Case study: verifying a long bibliography with Claude Managed Agents

An editor holds a reference list with several hundred URLs, all on a handful of known publisher sites, and wants a table showing which entries match their pages.

**Shape of the job.** The same check repeats across many items, and it amounts to cross-checking many sources. That is the territory of dynamic workflows, the feature for work with many pieces or more than one agent. The agent config gains

```yaml
multiagent: {type: "multiagent_20261001", workflows: {type: "enabled"}}
```

and the system prompt gains a line such as "Use a workflow run when a task requires checking many references." Since each agent in a run uses tokens, the session is given a budget.

**Web tools.** The URLs are already in hand, so the need is reading, not finding. Only `web_fetch` is switched on:

```yaml
configs: [{name: web_fetch, enabled: true}, {name: web_search, enabled: false}]
```

The publisher sites are added to the `allowed_domains` of `web_fetch`. The environment (the sandbox config) uses `limited` networking, the one `networking` option that restricts web tools, so the sites are listed in its `allowed_hosts` as well. The editor is told that this listing makes those hosts reachable from the sandbox too.

**Kickoff.** The table is one checkable deliverable, so the session starts from an outcome, whose rubric the harness grades and iterates against. "A thorough check" would be too vague. The criteria are explicit and can each be graded alone: a CSV with one row per reference, a `status` column filled in every row, and a `url` column matching the input list.